**A Java terminal chatbot with real-time web search over MCP**

For a Java chat application that works with real-time web data, an example exists that takes questions in a terminal and performs Brave Search queries when internet information is needed. It also draws on built-in knowledge, keeps track of earlier messages and merges material from several sources. Language understanding comes from Anthropic's Claude, and search arrives through the Brave Search MCP Server, reached with Spring AI's support for the Model Context Protocol (MCP), version 2025-11-25. The project is named brave-chatbot.